The disk on a Docker Compose host that serves Claude Code sessions for a small agency keeps filling up, although the repositories have barely grown. The IT generalist traces the growth to a folder called `_sessions`.

That folder belongs to the runner, which executes cloud sessions in a Claude Code self-hosted environment (public beta, Team and Enterprise plans). For each session it creates entries under `<base-dir>/_sessions/`, such as the Claude config directory with a local transcript copy, any uploaded files, and the session directory. By default these stay when the session ends. They accumulate on any disk that outlives the runner process, whether a persistent `--base-dir` or restarts on the same filesystem, as in the Docker Compose recipe.

He should size the volume for that growth, or start the runner with `--remove-session-state`. Any later session on that disk can read the leftovers, because every session runs as the runner's own user.